The Benchling connector is added to a Claude Team or Enterprise organization by an Organization Owner, in these steps:

1. Navigate to Admin settings > Connectors.
2. Click "Browse connectors".
3. Click "Benchling".
4. Click "Add to your team".
5. Get a Server URL from Benchling by clicking the link provided.
6. Paste the Server URL into the field provided.
7. Click "Continue".

The organization must be a Benchling customer with Benchling AI (Deep Research) and remote MCP enabled in its tenant, plus V3 API access including the AI Agents endpoint.